Someone adapting a skill in the Claude for Manufacturing plugin needs the burden rate for a calculation. The number might be in more than one place, or nowhere, and she has to decide where to look first.

The plugin's `shared/secret-config.md` settles it: "Every skill that needs a rate resolves it in this order, and no other."

1. The `MFG_*` environment variable, here `MFG_BURDEN_RATE`, if it is set.
2. A confirmed rate in the plant's rates file, priced with no label.
3. A placeholder in the same place, priced and labelled "placeholder rate — not confirmed".
4. Nothing, in which case the skill blocks the line that the rate feeds.

Skills are told to link to `secret-config.md` rather than restate the order, so her skill should point to that file.